**Walkthrough: taking down a Kustomize-managed MCP tunnel stack in Claude Enterprise**

Priya deployed her Claude Enterprise MCP tunnel stack with Kustomize and `kubectl apply`, and the tunnel is now being removed. An Owner has already removed the connectors. Installs made with Argo CD or `kubectl apply` (Kustomize included) follow the Helm instructions wherever their tool has none of its own, so she starts from the Helm version of the stop step:

```bash
kubectl -n mcp-tunnel scale deployment/mcp-tunnel --replicas=0
kubectl -n mcp-tunnel wait --for=delete pod --timeout=330s \
  -l app.kubernetes.io/instance=mcp-tunnel,app.kubernetes.io/component=gateway &&
  helm uninstall mcp-tunnel -n mcp-tunnel
```

Because her install came from `kubectl apply`, she drops `helm uninstall` and the `&&` in front of it. Her install uses the name `mcp-tunnel`, so the rest stays as written. An install under another name would use that name in place of `mcp-tunnel` in each command.

The wait times out on her first try. She looks for a stuck pod with `kubectl -n mcp-tunnel get pods` before she runs the commands again. When the pods are gone, she deletes the resources in this install's manifests from the cluster. An Argo CD user would instead have turned off automated sync first and would now delete the install's Application.

After the Owner archives the tunnel, Priya runs `kubectl -n mcp-tunnel get secrets` and finds `mcp-tunnel` and `tunnel-connect`, so the delete command names both:

```bash
kubectl -n mcp-tunnel delete secret mcp-tunnel tunnel-connect
kubectl -n mcp-tunnel get pods,secrets
```

Had she found more Secrets for a token, a CA or a certificate, she would have added their names. The final list should show nothing from this install. Only on Argo CD may renewal pods stay.